**Interview practice: design a tool-calling client for the Claude Messages API in Python**

*Prompt: your service calls `claude-opus-5-6` with client tools, meaning tools that your code executes. How do you structure it?*

A strong answer opens with the tool runner. For most implementations it is the recommended route, as it executes tools, formats results and manages the conversation with no custom loop.

*Follow-up: suppose you must write the loop yourself. What do you branch on?*

Branch on `stop_reason`. `tool_use` signals a tool for your code to run, `max_tokens` signals output cut off at the request's limit, and `stop_sequence` signals that one of your custom stop sequences was encountered.

*Follow-up: what do you take from a tool call?*

Walk `response.content`. From each block of type `tool_use`, use `name` and `input` to execute the tool, and keep `id` so the `tool_result` can echo it as `tool_use_id`.

*Follow-up: the limit hits in the middle of a call. What then?*

An incomplete call has to be requested again with more room:

```python
if response.stop_reason == "max_tokens":
    last_block = response.content[-1]
    if last_block.type == "tool_use":
        response = client.messages.create(
            model="claude-opus-5-6",
            max_tokens=4096,
            messages=messages,
            tools=tools,
        )
```

Good candidates add that this check is for requests without strict tools. With strict tools the response can drop the partial call altogether, so the inner test goes away and any `max_tokens` stop leads to a retry with a higher limit.

*Last question: does anything invalidate this design?*

Enabling Resumable Messages, a beta feature that lets one turn span several requests, does. The tool calls can then be in earlier responses of the turn, and that feature's own steps replace these for `max_tokens` and `tool_use`.